`ANTHROPIC_API_KEY` is where the Enterprise Admin API key goes when you manage Claude Tag Bundle credentials, the stored secrets that let Claude call outside services from Slack. The key's scopes decide what it can do: `read:claude_tag` permits reading credentials, and `write:claude_tag` permits changes to them. These calls belong to the Claude Tag API, a beta that uses the header `experimental-claude-tag-2026-10-21` and is open to Claude Enterprise organizations only.